Yuki is the lone admin fielding AI usage questions from six departments. She would like a person in each one to review the numbers, but promoting six managers to full administrators feels excessive.

Claude Enterprise lets her appoint a departmental "group owner," who reviews usage and answers the team's questions, without making that person an Owner or Admin. Yuki creates a custom role with the Analytics (Can view) admin permission, optionally adds Billing (Can view) so they can see the Usage page, and assigns the role to a small "usage reviewers" group.

Two limits apply. Admin permissions only work for members whose role is set to Custom. Analytics view access is also organization-wide, so a reviewer sees more than their own group. To give a group owner a view of just their team, Yuki can let them run smart reports scoped to their groups.